A token meant for an organization's Default Workspace should be requested with that workspace's own `wrkspc_...` ID. Workload Identity Federation on Claude Platform still accepts the word `default` as a stand-in, though the form is deprecated wherever it can appear: the environment variable `ANTHROPIC_WORKSPACE_ID` and the request field `workspace_id`. A request can also name no workspace at all when its federation rule has only one enabled. The server then selects that single workspace for the token, which is the behavior of an exchange sent without `workspace_id`.